The maker of a crossword-hint app runs everything on AWS and assumes that wherever Claude Fable 5.2 is offered, the quicker-output option comes along with it.

The two lists from November 9, 2026 differed. Claude Fable 5.2 launched on six platforms. Fast mode, which gave up to 2.5x faster output at premium pricing in Messages API requests, was listed for four.

| Platform | Claude Fable 5.2 | Fast mode listed |
|---|---|---|
| Claude API | Yes | Yes |
| Amazon Bedrock (`bedrock-runtime`) | Yes | No |
| Claude Platform on AWS | Yes | No |
| Claude Models on Google Cloud (Anthropic managed) | Yes | Yes |
| Claude Models on Google Cloud (Google managed) | Yes | Yes |
| Microsoft Foundry | Yes | Yes, as a separate deployment |

On either AWS route the app could use the model, but fast mode pointed it to one of the other four platforms.